Someone setting up a new agent on Claude Managed Agents, Anthropic's hosted beta surface for stateful agents, can be guided through the process in an interview format. The walkthrough is provided by the open-source `claude-api` Agent Skill, which is bundled with Claude Code. The subcommand that launches it is `managed-agents-onboard`:

```text
/claude-api managed-agents-onboard
```